The effort setting, `output_config.effort`, can disturb Claude prompt caching when its value changes. Message blocks can be invalidated, and on some models the tools and system caches as well. Two cases are safe. Explicitly setting the model's default effort equals omitting the field and invalidates nothing. On models with per-message effort support, an effort change sent in a `role: "system"` message within `messages` keeps the cached prefix intact.